**What is IFS Nexus Black?**

IFS Nexus Black builds AI-powered software for companies in manufacturing, field service, energy, aerospace and defense. Anthropic's customer story describes these as industries where keeping planes in the air, power grids running and factory lines moving isn't negotiable. IFS Nexus Black pairs AI specialists with the industrial knowledge of IFS, a global software company. IFS has four decades of experience, spread across manufacturing, energy, utilities, telecoms, construction and engineering, aerospace and defense. The flagship product of IFS Nexus Black is Resolve, an AI assistant for engineers that is built on Claude.